**Updating an open MCP Inspector web client from a shell**

Someone who has the MCP Inspector web client running can add, change or delete a saved server from a terminal, and the running web client picks up what changed. The saved servers live in the catalog, and the commands that write it are the MCP Inspector CLI's `--method servers/add`, `--method servers/edit` and `--method servers/remove`. None of them connects to the server that the entry describes.

```bash
mcp-inspector --cli node build/index.js --method servers/add --server my-server
```